**Is there a way to list our Claude Tag Bundles from Terraform?**

Yes. The Anthropic Terraform provider includes a data source named `anthropic_beta_claude_tag_bundles`. A data source reads existing objects, and this one returns the Claude Tag Bundles in an attribute called `items`. That attribute is read-only and has the type Attributes List, so each entry describes one Bundle through a set of nested attributes.

```hcl
data "anthropic_beta_claude_tag_bundles" "all" {}
```

The provider's only official source address is `anthropics/anthropic`, and `terraform init` installs it from the Terraform Registry for any configuration that uses that address. The provider is in public beta, and Anthropic warns that there may be breaking changes that require updates to your configuration.